**Access for the person who handles payment details**

A finance colleague who maintains an organization's billing details in the Claude Console and keeps an eye on usage and cost data fits the role named Billing. That colleague also gets the playground and can see MCP tunnels. The organization's Claude Code workspace, however, stays closed to this role, so it does not suit someone who needs to get into that workspace.